The LeanData MCP, which links Claude to LeanData Orchestration and Scheduling, covers six scheduling operations for admins. Through Claude, they can check live availability, route and book meetings, and reassign meetings. They can also approve credit requests, find broken calendar connections, and pull meeting metrics.